"It just says 403," Amara tells a colleague. Her research assistant logs only the status code when a remote Model Context Protocol (MCP) server refuses a request over HTTP, so she cannot tell which permission is missing.

The details sit in data her client throws away. In the MCP authorization specification (version 2026-07-28), step-up authorization is the flow for getting a new access token with more scopes, and its first step is parsing the error information. That information comes from the authorization server response or from the `WWW-Authenticate` header. A runtime refusal can look like this:

```http
HTTP/1.1 403 Forbidden
WWW-Authenticate: Bearer error="insufficient_scope",
                         scope="files:write",
                         resource_metadata="https://mcp.example.com/.well-known/oauth-protected-resource",
                         error_description="File write permission required for this operation"
```

Here `error` gives the type of failure, `scope` gives the minimum scopes the operation needs, and the optional `error_description` explains it in readable words. Amara's client parses these values before working out which scopes to request.